`aws-external-anthropic:*` grants less than its name suggests once an IAM statement on Claude Platform on AWS pairs it with one workspace ARN. The wildcard does match account-scoped actions, but the ARN constraint filters them out, and it does so silently.

```json
{
  "Effect": "Allow",
  "Action": "aws-external-anthropic:*",
  "Resource": "arn:aws:aws-external-anthropic:us-west-2:123456789012:workspace/wrkspc_01AbCdEf23GhIj"
}
```

A role holding this statement gains neither `CreateWorkspace` nor `ListWorkspaces` from it. The encryption key actions and the account-scoped telemetry destination actions are among the other actions removed in the same way.